**I assumed Claude Code only strips invisible characters from text typed or pasted into the input box. Does a prompt passed as a command-line argument skip that?**

It doesn't skip it. Claude Code also removes invisible Unicode characters, such as tag characters, bidirectional controls, and zero-width spaces, from a prompt you pass at launch:

```bash
claude "fix the login bug"
```

When it finds any, it removes them, displays a notice, and sends the cleaned prompt. There is one exception. If the cleaned text would start with `/`, Claude Code doesn't send it, and instead places it in the input box so you can review it and send it yourself.